Claude Models on Google Cloud comes in two offerings, and fast mode for Claude Opus 5.6 is priced separately in each. Fast mode is the premium option with up to 2.5x higher output tokens per second. On the Anthropic managed offering, Anthropic's listed prices apply: $8 per million input tokens and $40 per million output tokens. On the Google managed offering, Google Cloud sets fast mode prices, including the one for Claude Opus 5.6.